Understanding complex healthcare domain logic while still maintaining code quality standards was the ability that stood out when several AI coding solutions were evaluated for Medgate, a European telemedicine company. The tool singled out was Claude Code. This assessment comes from Marc Lecoultre, CTO of Medgate's consulting partner OWT, who called that ability "exceptional."